A GitHub Actions workflow written by Hannah, a release engineer, can't install her team's Claude Code plugin. The marketplace, or plugin catalog, lives in a separate private repository, and the workflow uses only its default token.

That token can access the workflow's own repository and nothing else. A private marketplace in another repository calls for a personal access token or an app token with read access to it. In any CI/CD environment, a git credential helper must be configured before plugins are installed from private repositories. On GitHub Actions, Hannah exports the token as `GH_TOKEN`, runs `gh auth setup-git`, and installs afterward:

```bash
export GH_TOKEN="$MARKETPLACE_READ_TOKEN"
gh auth setup-git
claude plugin marketplace add your-org/your-marketplace
claude plugin install code-formatter@your-marketplace
```

`MARKETPLACE_READ_TOKEN` is her own name for the stored token.